A ski resort operator keeps a weekly chart of how its teams use Claude, fed by a script that reads the Compliance API Activity Feed. The totals look too low. In the script, the developer finds a shortcut: it requests a number of activities with `limit` and quits as soon as a page comes back with fewer than that.

That shortcut is the bug. The Claude Platform release notes of December 8, 2026 stated that an Activity Feed page can hold fewer than `limit` activities, so a short page doesn't show that the end was reached. The signal to read is `has_more`. The script should request the next page whenever more remain and stop only when `has_more` is `false`, however few activities the current page held.